**Q: How do I find SSL inspection bypasses in ZIA using Claude's Zscaler plugin?**

Run this slash command from the Zscaler plugin:

```
/audit-ssl
```

It audits the SSL inspection rules in ZIA, Zscaler's internet access product, and does three things. First, it lists rules by their action, and the actions named in the Claude marketplace description are `INSPECT`, `DO_NOT_INSPECT`, `DO_NOT_DECRYPT` and `BLOCK`. Second, it identifies bypasses. Third, it assesses risk. The command is one example of the security configuration auditing that the plugin offers for the Zscaler cloud security platform.